**Five misreadings of the rules in a Claude API latency search, corrected**

Each claim below gets a rule wrong in a measured search, the staged comparison of many latency changes to a Claude API workload on an eval. A configuration is a combination of model, effort and thinking, and noise is the gap between two side-by-side runs of the current setup.

**"Only the main wait needs a rule."** The first rule names the wait and its percentile, and it also records any limit on a second wait that the user watches. That limit is held to the same test as the quality bar.

**"Everyone knows what hitting the latency target means."** Where a target exists, the rule defines meeting it, for example as a point estimate under the target in every pass.

**"The quality bar filters the test list."** The bar, whether chosen by the user or left at the default, determines which configurations are kept and has no say over which are tested. It needs a number and a test, such as the lower end of the interval over tasks reaching the bar or exceeding it.

**"A hair above the bar passes and a hair below fails."** A point estimate within the noise of the bar, on either side, earns another pass before any call is made. A configuration that remains inside the noise after that pass is reported as undecided.

**"Tasks should always be held out for the final re-run."** Setting tasks aside is right only if both sets keep enough tasks for the chosen percentile. Otherwise the final re-run is a fresh pass over the same tasks, a fact that the report states.